Priya runs infrastructure for a logistics company whose outbound traffic all goes through a corporate proxy. A developer starts a cloud session, the machine on Priya's network picks it up, and then nothing happens: Claude never answers the first message. Priya's first idea is to raise the timeouts.

Her team uses Claude Code self-hosted environments, in public beta on Team and Enterprise plans. In this setup, runners deployed inside the company network execute Claude Code cloud sessions. Raising the runner's timeouts doesn't help with this symptom. When runners reach `api.anthropic.com` through a proxy, the fix belongs on the proxy. Priya needs to configure it to pass the session's `/worker/events/stream` response through as it arrives. So the request goes to whoever manages the proxy, with that path named exactly, and the runner's timeout settings stay as they are.